**We sent out a capital call through Juniper Square and I'm chasing the stragglers. Some LPs paid only part of what they owe. Will the Claude plugin pick those up too, or only the ones who paid nothing?**

It picks up both. The Juniper Square plugin for Claude includes a skill called `capital-call-follow-up`, which follows up on a Juniper Square capital call. The marketplace listing says it finds every investor who still owes money on the call, and it names partial payers as included. The skill also looks at the notice for the call: it checks that the notice was published to each of those investors and whether they opened it. That lets you see who has an outstanding balance alongside whether the notice was published to them and opened.